A tutoring coordinator wants a quick look at the lessons booked on her Zoom account before she writes any application code. A single command from the terminal is enough.

The meeting-lifecycle example in the rest-api skill of the partner-built Zoom plugin, kept in the GitHub repository anthropics/knowledge-work-plugins, lists a user's meetings with a GET request:

```bash
curl "https://api.zoom.us/v2/users/me/meetings?type=scheduled&page_size=30" \
  -H "Authorization: Bearer ACCESS_TOKEN"
```

The path `/users/me/meetings` sits under the base URL `https://api.zoom.us/v2`. The parameter `type=scheduled` asks for future meetings, and `page_size=30` sets the page size. She replaces `ACCESS_TOKEN` with her own token, which travels in the `Authorization` header after the word `Bearer`. The example's prerequisites are a Server-to-Server OAuth token and, at minimum, the scopes `meeting:write` and `meeting:read`.